**A long style guide at the top of every request**

A newsroom editing tool sends the same lengthy style guide ahead of each article. Processing that identical text repeatedly adds time and cost.

Prompt caching on Claude Platform reuses a cached prompt prefix, the opening portion of a prompt, from a recent request to reduce processing time and cost. The style guide is a natural prefix.

Two lifetimes are available. The default is 5 minutes, and each use of the cached content refreshes it at no extra cost. During a busy shift, with articles arriving every minute or two, those refreshes keep the guide cached. A 1-hour lifetime is also offered, for a higher cache write price than the default. It suits the quiet night desk, where twenty minutes may pass between articles and a 5-minute entry would lapse.